Month-end close is a period when a bookkeeping agent may look at ledger entries but must not post new ones. The developer announces the freeze to Claude with a mid-conversation system message, available in the Claude API on models that accept system messages:

```json
{
  "role": "system",
  "content": "The books are frozen. Read entries only; do not post."
}
```

This tells Claude about the freeze in the operator's voice, yet it is not a lock. A `role: "system"` message doesn't guarantee that Claude follows the instruction. A limit such as read-only mode should be applied in the code that runs the tools.

For the bookkeeping agent, the function that executes tool calls checks the freeze flag itself and declines to run the posting tool while the flag is set, whatever Claude asks for.